`"error"` mode of `prefix_mismatch_behavior` makes edits to a Claude conversation's history loud. One such edit is pulling a file or stored memory out of `system` or the opening message of a conversation already under way; on 2026-12-16 the Claude API was observed to answer it with a 400. The edit invalidates every earlier thinking block, even though relocating untrusted text to a `tool_result` block is a safety fix. Conversations that use the `tool_result` form from their first request never need the move.